**How do I tell Claude "started, result coming later"?**

My `run_tests` tool takes four minutes. I went looking for an async flag in the tool definition on the Claude Messages API and found none. How do I keep Claude working meanwhile?

No such flag exists, because you decide call by call. Make the call's first result a `tool_result` block with `status: "running"`, then send another `tool_result` for the same call once the outcome is ready. If Claude's response contained other tool calls, answer them in the same message as the running result, as usual. Keep the running result's `content` short: say that the work is in progress and include an identifier such as a job ID. The request must declare the wait tool (`wait_20261101`), the tool must be a custom one that the request defines, and the model must be Claude Opus 4.8 or newer.